Tracing how an application assembles its system prompt for the Claude API may turn up a line that appends a request ID, or a tool description that embeds the current time. A cost reviewer notes each such varying value and also sizes the system prompt and tool schemas as a whole. Size and dynamic content are the two questions asked about the prefix, the name given to the system prompt and tool schemas together in a code-based cost profile.